**Amazon Bedrock authentication for Claude models**

Amazon Bedrock requires AWS credentials for access to Claude models. The credentials can be supplied directly or through AWS credential providers. `ANTHROPIC_API_KEY`, which authenticates requests to the standard Claude API, is not the authentication method for Bedrock. The evaluation data in the Claude Cookbook guide "Retrieval augmented generation" (July 2, 2024) drew this distinction and described the two approaches as fundamentally different.